A test automation specialist starts a container and launches her browser script on the very next line, and she needs the script to hold off until the web app is actually up. She is working with the computer use demo in Anthropic's claude-quickstarts repository, whose interface is a Streamlit app.

The demo's `verify` skill, an instruction file for checking changes end-to-end, handles the wait by polling Streamlit's health endpoint right after `docker run`:

```sh
until curl -sf localhost:18501/_stcore/health >/dev/null; do sleep 1; done
```

The loop requests `/_stcore/health`, discards the output, and sleeps one second between failed attempts. It ends as soon as `curl` succeeds. The port is 18501 because the skill runs its `cu-verify` container with `-p 18501:8501`, which maps that host port to 8501 inside. Once the loop exits, she can start driving the UI with Playwright.